Suppose a Rust program looks through an organization's webhook endpoints and then deletes one of them. The first step is `GET /v1/organizations/webhooks`, which gives back a `Page<BetaOrganizationWebhookEndpoint>`. The second is `DELETE /v1/organizations/webhooks/{webhook_endpoint_id}`, whose result has the type `BetaDeletedOrganizationWebhookEndpoint`. With the Anthropic Rust SDK, those steps are the beta methods `list(WebhookListParams)` and `delete(WebhookDeleteParams)` on `client.beta().organization().webhooks()`.

```rust
// params: WebhookDeleteParams
client.beta().organization().webhooks().delete(params).await
// returns BetaDeletedOrganizationWebhookEndpoint
```